Rangers at a state parks department write visitor notices in a vendor's Claude-based drafting tool. The department's developer is preparing Anthropic's application and finds a checklist that seems written for companies, with owners, revenue and registration dates.

A public body, such as a government agency, follows a shorter list when it applies from a vendor's link for zero data retention or Enterprise Frontier Safeguards (EFS, in beta). It provides a government web page that names it, and it can skip the finance figure, the majority owner and the registration details. A separate legal entity, or a government-owned or controlled lab, enterprise or fund, still gives its registration details.

If the Verification Portal, Anthropic's site for applying to programs, asks the agency for a business check, the developer should pause there and ask the Anthropic account team or contact support before starting it.